A meal-kit company's substitution helper shows "Busy, try again in a moment" for every HTTP 429 from the Claude API. One evening customers see that banner for hours.

The status alone is ambiguous. A 429 with error type `rate_limit_error` can mean that a rate limit (requests over a period of time) was exceeded, or that the organization reached the monthly spend cap of its usage tier. Two signals identify the spend cap. Its response carries no `retry-after` header, and on the Messages API its `error.details.error_code` is `enforced_spend_limit_reached`.

This Python check runs on the parsed JSON body of a Messages API error:

```python
def is_spend_cap(body):
    details = body["error"].get("details") or {}
    return details.get("error_code") == "enforced_spend_limit_reached"
```

When it returns `True`, the helper should drop the "try again" wording, because retrying fails until access resumes.